**Telling the Claude API which external key to update**

To pick out the CMEK external key config that should be modified, a request puts the key's ID in the URL path rather than in the JSON body. That ID is a string whose length may not exceed 2048, and it fills the `external_key_id` path parameter of Update External Key. A version header may accompany the call but is not required; its name is `anthropic-version`.

```
/v1/organizations/external_keys/ekey_01SDCCSbTxrXDpWc1phhtcfK
```